An event-catering company's agent checks ingredient prices through a wholesaler's API, which requires a token. While Anthropic hosted the container, the token came from a vault. Now that commands run in the caterer's own container, the developer needs another way to supply it.

The earlier setup used a Claude Managed Agents vault `environment_variable` credential. In a `cloud` environment, the secret is substituted at Anthropic-managed egress, the point where traffic leaves the sandbox. In a `self_hosted` environment the egress belongs to the developer, leaving nowhere to substitute the secret, so this credential type is not yet supported there.

Two options fit. The developer can use MCP credentials, or define a host-side custom tool, such as a price lookup that the caterer's application handles on its side using the token. If neither suits, a `cloud` environment still supports the vault credential.